**Q: We'd love an agent that sweeps stale tickets every Friday night, but finance worries about an unattended job running up costs. What does Claude Managed Agents give us?**

Scheduled deployments cover both concerns. They are the Claude Managed Agents (beta) feature for running an agent on a recurring cron schedule, and they consist of deployments and deployment runs. In the SDK these appear as `client.beta.deployments.*` and `client.beta.deployment_runs.*`, and the SDK sends the `managed-agents-2026-04-01` beta header on those calls automatically.

For control over an unattended job, deployments support pause as well as auto-pause. For finance, spend caps are available in the form of deployment budgets. A Managed Agents budget amount is expressed in cents, so "500" means $5.